`web_search` is the only Claude Managed Agents web tool whose domain entries may end in a path suffix, for example `example.com/blog`. Such an entry cannot contain spaces or any of `?`, `#`, `$`, `,`, `|`, `^`, `!`. The search provider matches the suffix as a URL pattern, so plain hostnames are the preferred choice. On `web_fetch`, a path is not accepted in either `allowed_domains` or `blocked_domains`.

```json
{
  "type": "web_search",
  "name": "web_search",
  "enabled": true,
  "allowed_domains": ["example.com/blog"]
}
```